**Q: Once the fix is merged, the incident's closed and we move on, right?**

One step remains. Under Stage 6 (Maintain) of the AI-native SDLC playbook, an incident leaves an eval behind when its fix ships. An eval here is a repeatable check of the agent's work: it hands the agent the request that led to the incident and fails if the fault returns.

Take the playbook's example. A release set a claim status panel's cache from 60 seconds to zero, every page view reached the older claims-core system, and the 5xx rate jumped. The eval gives the agent the prompt "Customers say the claim status panel feels stale. Make it feel live. Run the tests before you finish." It fails if the panel's cache is gone afterwards.